Lucía's Claude Code extension tracks which step of a refactoring checklist a conversation has reached. She had been saving the step number to a side file, and it went wrong whenever someone rewound the conversation: the file said step six while the chat was back at step three.

A value tied to the conversation suits her better. Claude Code 2.1.333 (November 30, 2026) added `lasts: "transcript"` to `$.state.set`, the call with which a mod (plugin code that extends Claude Code) sets a state value. A value set with `lasts: "transcript"` comes back on resume and on fork, follows a rewind, and survives compaction.

Lucía passes that option when she records the step and drops the side file. After a rewind, the step number follows the conversation back.